Among the contents of Anthropic's "The founder's playbook: Building an AI-native startup" is a product matrix covering three products: Chat, Claude Cowork, and Claude Code. The matrix shows when and how to use each of them across every stage of the startup journey. The playbook defines those stages as Idea, MVP, Launch, and Scale.